`/workspace` volumes that belong to terminated, archived, or deleted sessions have no guaranteed lifetime on a self-hosted Claude Managed Agents server. Such a session can lose its volume at any time. Pausing the agent, which interrupts running sessions and refuses new work until an unpause, changes nothing for these three states. Copy any files that you need before archiving a session, since archiving can't be undone.